Halfway through tidying his automations, a real estate agent named Victor remembers that he also has to look up a contact and check his calendar in GoHighLevel. Neither task has anything to do with a workflow.

The Workflow Builder for GoHighLevel plugin, listed in the Claude marketplace, has a skill for such requests: more-gohighlevel-tools. Its listing says the skill reads or changes any part of GoHighLevel other than workflows and shows everything MakeBox, whose tools the plugin uses, can do there. It is meant for use when no other installed skill fits. The listing puts the range at more than 700 actions for contacts, conversations, calendars, deals, invoices, emails, social posts, AI agents and more, so both of Victor's tasks fall in named areas. He can also ask what else MakeBox can do in GoHighLevel.